**How to set up the MongoDB Atlas fraud-review notebook for Claude Managed Agents**

This Python notebook from the Claude Cookbook connects MongoDB Atlas to an agent on Claude Managed Agents, where Anthropic hosts the agent loop and sandbox.

1. Gather the requirements: Python 3.11+, an Anthropic API key, and an Atlas cluster. A free M0 cluster is enough for vector, full-text, hybrid `$rankFusion` and graph traversal, so a paid tier is not required.

2. Work from a clone of the repo. From its root, run:

```bash
uv sync --all-extras
cp .env.example .env
```

3. Edit `.env`. Add `MONGO_URI`, the cluster's SRV connection string, and add Anthropic auth if it is not already configured.

4. Run the notebook's install cell:

```python
%pip install -q "anthropic>=2.0.0" pymongo python-dotenv cryptography pyjwt
```

The Anthropic SDK drives Managed Agents through `client.beta.*`. `pymongo` is the host-side data path to the database. `cryptography` and `pyjwt` sign and verify the AP2 mandates used in the example. This cell fetches PyPI packages only. The notebook also imports the neighboring `mongodb_on_cma/` package and `utilities.py`, which is why step 2 calls for a clone.

5. Decide whether you want an embeddings provider. You can skip this step, because the seed fixture comes with precomputed embeddings. For the live-embedding and reranker paths, set one of two keys: `MDB_ATLAS_API_KEY` for the MongoDB Atlas AI endpoint, which serves both `/v1/embeddings` and `/v1/rerank`, or `VOYAGE_API_KEY` for the `voyageai` SDK. Setting `ENABLE_RERANK=1` adds the reranker as a second stage.